**Why weaker evidence counts for more without a brand guide**

If discovery turns up no official brand documentation, something else has to stand as evidence. Templates then serve as the main explicit record, and transcripts best show how the brand really communicates. Design files and competitive context gain value in the absence of formal docs, and old documents matter more with nothing current to replace them. These four arguments justify higher trust weights for the OPERATIONAL, CONVERSATIONAL, CONTEXTUAL and STALE categories respectively when zero AUTHORITATIVE sources are found. They come from the ranking reference of discover-brand in Brand Voice, Tribe AI's Claude Cowork plugin.